A moving company has postponed one recommended Claude safeguard until next season. Its two administrators disagree about how to record that, and they ask the developer of the IT scorecard whether the wording changes anything.

It changes the result. On the Security posture page in claude.ai Organization settings, two attestation values describe a control that is not in place. Accepted risk (`accepted_risk`) adds that the organization accepts the risk, and on an automatic or manual control it counts as `passed` for as long as it is in effect. Failed (`control_failed`) gives the result `failed`. The scorecard therefore can't treat `passed` from the Compliance API as proof that a safeguard exists, because a passing control may be missing and covered by an accepted risk. A caption such as "passed, including accepted risks" describes the number accurately.